Omar built a product guide as a Claude artifact that answers questions with Claude and pulls details from a connected app. It works for his signed-in teammates. A reseller who opens the public link reports that those parts do nothing.

This is expected for artifacts shared by link from a Claude Team or Enterprise organization, whether through External sharing or an individual allowance for that artifact. The artifact may leave the organization and the reseller can open it, but connected apps and Claude features don't work for people who open the link from outside the organization. They also don't work for anyone who opens it without signing in, so a teammate of Omar's who is signed out hits the same limit.